An empty `thinking` field does not make a thinking block free on later Claude API requests. If the model keeps the block, it counts at the length of the full thinking, whatever text is visible. Switching thinking off does not necessarily remove the cost either, because blocks from earlier turns can stay in the context and be billed as input.